**Authenticating a Claude apps gateway to Anthropic with no static credential**

A workload that already has an OIDC JWT, such as a CI platform's id-token or a Kubernetes projected service-account token, can use it in place of a static API key or bearer on a `provider: anthropic` upstream. You mount the JWT as a file, having first created a federation rule. From there the Claude apps gateway trades the JWT for a short-lived bearer and keeps it refreshed on its own. This arrangement is called Workload Identity Federation.